**MCP Registry uptime target**

The official MCP Registry is an open catalog and API for publicly available Model Context Protocol (MCP) servers, hosted at `registry.modelcontextprotocol.io`. Its availability target appears among the success criteria in the charter of the MCP Registry Working Group: uptime of at least 99.9%, with automated monitoring and alerting in place. The figure is a goal by which the group measures its own success. Operating the hosted service, including uptime, monitoring and incident response, falls within the group's scope.